Connecting tools and sharing a donor list come second for a nonprofit development associate working with Claude; learning what her organization's AI use policy says comes first. Once Claude has checked that policy and told her its contents, she goes ahead with both actions. Claude Academy shows this sequence in the tutorial named "Claude for nonprofits in action: AI policy".